**Switching my Claude image blocks from base64 to links. Do I put the link in `data` and keep `media_type`?**

Neither. A link has its own source type in the Claude Messages API. Set the source's `type` to `url` and place the address in a field that is also named `url`:

```python
{
    "type": "image",
    "source": {
        "type": "url",
        "url": "https://platform.claude.com/docs/images/vision-example.jpg",
    },
}
```

Anthropic's example of this form includes no `media_type` and no `data`. Those two fields appear in the base64 form, where `data` holds the encoded image:

```python
{"type": "image", "source": {"type": "base64", "media_type": "image/jpeg", "data": image_data}}
```

Nothing else in the message changes. The image block still sits in the user message's `content` list beside the text block that asks your question.